**`to_session_thread_id`, `from_session_thread_id` and `content` in thread messages**

`to_session_thread_id` and `to_agent_name` belong to `agent.thread_message_sent`. On the primary stream of a Claude Managed Agents (beta) session, that event records the primary agent sending a subagent a task or a follow-up message. `from_session_thread_id` and `from_agent_name` belong to `agent.thread_message_received`, which on the same stream records a subagent's report or question reaching the primary agent. Each of the two events includes a `content` field with the message.